**Q: I've been doing this a while. My habit is to run a new Claude prompt several times, find a weird edge case or two, and patch the wording. That covers me, doesn't it?**

It covers you better than a single test would, but it doesn't cover you fully. Testing a few times and tweaking the prompt for a corner case or two fixes only the cases you happened to think of. Users often do very unexpected things that you haven't considered, so your application remains vulnerable. The more dependable route is an evaluation pipeline: automated testing that scores the prompt so that you can iterate on objective data. That route costs more effort upfront than your current habit.